Marcus, a grant writer at a community arts nonprofit, used to run long jobs on his laptop and find that they halted whenever he left for a meeting. He wonders why that happened and why it changed. Before the July 7, 2026 launch on mobile and web, Claude Cowork, the product where a user hands Claude a task to complete, lived on the user's laptop, so the work stopped when the user stepped away. Anthropic's stated reason for the change was that people keep giving Claude bigger jobs, and work of that size doesn't fit in one sitting. In Anthropic's words, "It accumulates overnight, between meetings, on the train." The launch, which began as a beta with Max users, was meant to keep jobs like Marcus's from stopping when he walks away.